**The `claude_project_document_id` response field**

`claude_project_document_id` is a string field in the response of Delete project document, a Compliance API endpoint in the Claude API. It holds the ID of the project document that was deleted. The field appears in the 200 response to `DELETE /v1/compliance/apps/projects/documents/{document_id}`, next to `type` and the deprecated `id` field, which always has the same value. The deletion it reports is a permanent hard delete.